**Claude Code for model validation at an investment firm: what does it do, and with what access?**

Anthropic's guide "The AI investment firm" covers this in its chapter on middle-office risk management, and the access it describes is read-only. With that access, Claude Code does two things for validation reports. It reproduces the results of the model under review, and it compares the model's documentation against its code. The guide groups this work with counterparty monitoring under a single use case, "Validating models and monitoring counterparties", which is one of four main use cases that it lists for risk teams.